**`invalid_client` on every refresh since this morning. Do my customers need to approve the app again?**

No. On a Linked billing token refresh (Claude Platform OAuth, beta), a `4xx` other than `invalid_grant` revokes nothing. `invalid_client` says that your client assertion failed. That assertion is the JWT from your identity provider that authenticates your app to `auth.claude.com`. Check it against the required client assertion claims, fix it, and send the same refresh tokens again.

Handle `invalid_request` and similar `4xx` errors the same way: correct the request, then resend. Two responses follow different rules. A `429` calls for waiting and not for a fix, and `invalid_grant` means that you stop sending that token.